Camille leads a small product team and keeps one long-running Claude conversation for the backend and another for the mobile app. Whenever an API decision lands, she copies it from one and pastes it into the other.

Those conversations are Projects in Claude Code (public beta), each an ongoing conversation where Claude coordinates a stream of related work. Messages between projects remove the copying: Claude in one project can message Claude in another of her projects to pass on a decision, ask a question, or hand over work.

Availability depends on the plan. Pro, Max, and Ultra plans have the feature. On Team and Enterprise plans, an Owner first needs to turn on the **Messages between projects** setting at **Organization settings > Projects** (claude.ai/admin-settings/projects). Camille's company is on Team, so she asks an Owner before trying it.